A department head deciding whether to roll out Anthropic's Operations plugin wants to know what his team would actually get in hand from its audit-related help.

The plugin's compliance-tracking skill states this under its "Output" heading:

```
Produce compliance status dashboards, gap analyses, audit prep checklists, and evidence collection plans.
```

Claude is thus told to produce four kinds of output: compliance status dashboards, gap analyses, audit prep checklists and evidence collection plans. In the skill's terms, a gap analysis compares requirements with the current state and includes a prioritized remediation plan and a timeline to compliance. The department head can weigh these four deliverables against what his team prepares today. The skill is stored at `operations/skills/compliance-tracking/SKILL.md` in the GitHub repository anthropics/knowledge-work-plugins.